**Avoiding the bookkeeping of resending Claude's reasoning**

Writing a custom loop for Claude API tool calls with thinking brings a duty on each round. The assistant message has to go back whole with the tool result, including all `thinking` and `redacted_thinking` blocks in the sequence they arrived. Claude treats the next request as a continuation of one response, which is why the reasoning behind the call must be present. Developers who would rather not manage this can use the tool runner, which sends the blocks back for them.